For a "before and after" panel in a ski resort operator's admin console, a developer needs the control's name, the old answer, the new answer and the date when the answer runs out. The prototype concatenates all four into one message string that cannot be filtered.

Anthropic's mapping for the Compliance API's `org_security_control_attestation_updated` Security posture activity gives each its own attribute in the Open Cybersecurity Schema Framework (OCSF 1.6.0, an open security event schema). An attestation is a person's statement about a security control. Copy all four fields unchanged:

- `control`, such as `mdm_chat_required_organization`, goes to `entity.uid`.
- `status`, the attestation's value, goes to `entity.data.status`.
- `review_date`, the attestation's end date, goes to `entity.data.review_date`.
- `previous_status`, the value before the change, goes to `unmapped.previous_status`.

The old value sits under `unmapped`, apart from the current one. Leave out any attribute whose field is absent or `null`.